**Q: Why is the cost review asking me how many tickets our agent resolved? I thought Anthropic's reports had everything.**

They have half of what is needed. For a free Claude API cost-per-task baseline, Anthropic's usage and cost reports supply the dollars, which are the numerator. The per-task denominator, such as the number of tickets your agent completed, has to come from you or from your application's own logs. Dividing the reported spend by that count gives cost per task without paying for any new API calls. If your project has several workloads, such as an interactive path and a nightly job, work out the figure for each one separately instead of blending them.